To let a shipping-label agent run `curl` against a courier's API, a developer at a secondhand bookshop writes the API key into a file when each sandbox starts and deletes it afterwards. In between, any command the agent runs can read the key, and he would prefer that it never arrived there at all.

Environment variable credentials in self-hosted Claude Managed Agents replace that workaround. The sandbox, where the agent's commands run, receives only a placeholder for the secret. When a command calls the courier, the egress gateway puts the real value into the agent's request. The call carries the working key, while the sandbox has held nothing but the stand-in.

This option is meant for the bookshop's case: an agent's own commands have to call a service, and the secret should stay out of the sandbox.